**Workato's platform in sequence: what existed and what was planned**

Anthropic's case study on Workato, a large North American software company that uses the Claude Platform, separates what was already in place from what was on the roadmap.

**The base.** Workato, described there as a leader in agentic orchestration, connects AI agents across 14,000+ enterprise applications. It does so with 1,200+ connectors and custom integration tools, and it has 900,000+ pre-built workflows ready for rapid deployment.

**The MCP layer.** MCP servers are the connections through which an agent such as Claude reaches business systems, and Workato offers managed ones as Workato Enterprise MCP. Two executives commented on the role of MCP. Nasdaq's Vice President of Enterprise Solutions, Angela Stewart, called it "the universal bridge between AI and enterprise action." The Chief Information Officer at .monks, Laurent Farci, said it was quickly becoming the standard for how AI works with corporate applications.

**Governance, already built in.** Three controls were part of the platform when the case study was written: rate limiting, full recipe lifecycle management, and verified user access with role-based controls.

**The roadmap.** Workato planned to let its own AI agents, known as Genies, take both roles in MCP: consuming MCP servers, and being exposed as MCP servers themselves. The intended result was composable architectures in which specialized agents become building blocks for complex workflows. Workato's stated goal was to make Claude-powered agents a natural extension of how enterprises already orchestrate their operations.